The Model Context Protocol (MCP) is an open standard that connects AI apps to tools and data. Anthropic launched it in the November before its May 1, 2025 announcement of Integrations, the feature for connecting apps and tools to Claude. From that launch until Integrations arrived, support for MCP was limited to Claude Desktop, working through local servers.